**Charts in coding sessions on a Mac but not in WSL**

A data engineer on a MacBook gets a plot of benchmark timings inside her coding session. Her teammate, who works in WSL, never sees that kind of plot and suspects a broken install.

The difference is the platform. In Claude Desktop on third-party (3P) 19.28495.1 or later, Claude can draw charts with Claude Code's own chart tool in a Code session on a macOS or Linux device, or over SSH on a macOS or Linux host. A session on Windows or in WSL has no such charts.

An administrator who wants the tool gone for everyone adds its name to `disabledBuiltinTools` in managed configuration:

```
mcp__easel__chart
```

The general drawing tool is separate and is turned off with `mcp__visualize__show_widget`. In an organization managed from the Enterprise Admin Console, the chart tool is also off if the organization has zero data retention.